Short spoken commands are how Kenji, a site reliability engineer, uses Claude Code: he holds the dictation key, says a sentence and lets go. He wants letting go to be the last step, with the prompt already on its way.

The `voice` setting in Claude Code has a Boolean for that, `autoSubmit`. It sends the prompt at the moment the dictation key is released. It applies in hold mode only, the mode where you keep the key down while speaking, so Kenji pairs it with `"hold"`:

```json
{
  "voice": {
    "enabled": true,
    "mode": "hold",
    "autoSubmit": true
  }
}
```

If he later changes `mode` to `"tap"`, `autoSubmit` no longer applies; in that mode one tap starts recording and a second tap sends. Voice dictation requires a claude.ai account.